Google Sheets or Excel is the default home for the lightweight CRM that Claude builds, under the crm-autopilot skill in Anthropic's Small Business plugin, for owners who have no CRM. The skill gives a practical reason: every owner can open such a file, share it and take it with them. Notion is chosen when the owner already uses it, and the skill judges it better for notes and worse for anything numeric. When nothing is connected, a local file still works. On the question of location, Claude is told: "Ask once, then stop asking."